**Which `kms:` permissions go on the human's role (not the key policy's service principal) for CMEK on Claude Platform on AWS?**

To attach a customer-managed encryption key (CMEK) to a workspace, the IAM principal that signs in to the Claude Console needs three AWS KMS permissions on that key: `kms:DescribeKey`, `kms:Encrypt` and `kms:Decrypt`. They go alongside `aws-external-anthropic:UpdateWorkspace` or `aws-external-anthropic:CreateWorkspace`.

A fourth, `kms:ListKeys`, is a convenience. Paired with `kms:DescribeKey`, it lets the person pick the key from a list, and that step is optional. A role that skips list-picking can leave `kms:ListKeys` out, but it still keeps `kms:DescribeKey`, because attaching requires it.